`wage-hour-qa`, a skill in the employment-legal plugin of Anthropic's claude-for-legal GitHub repository, tells Claude not to state a wage-and-hour or employment rule from memory. Every answer is meant to be grounded in a researched, cited primary source, such as a statute, regulation, wage order or case, that has been verified for currency. When the current state of the law cannot be verified, the skill directs Claude to say so and flag the point for attorney verification.